**`between_tools` worked on Claude Sonnet 5.5, so I assumed Sonnet 5.6 has it too. It doesn't?**

No. Claude Sonnet 5.5 is the one model on the Claude Messages API that accepts this thinking type. Claude Sonnet 5.6 answers it with a 400 error, as does every other model.

```json
{"model": "claude-sonnet-5-5", "thinking": {"type": "between_tools"}}
```

With that setting, Claude Sonnet 5.5 does no up-front thinking, and progress updates come back with text. Two limits apply even there. Effort, set at `output_config.effort`, has to be `low`, `medium`, or `high`, because `xhigh` and `max` produce a 400 error. The type also stands alone in the object and takes no companion fields, so adding `display` to it returns a 400 error as well.